Stage managers use a lighting-cue assistant built on the Claude API, and its maker pages an engineer whenever Anthropic asks for a review of flagged messages. Browsing the bucket one afternoon, the engineer finds a week-old follow-up message from Anthropic in a folder that nothing watches.

That file is a Safety Notice from Enterprise Frontier Safeguards (beta). Besides Safety Cases, which are the investigation requests, Anthropic can write Safety Notices about them. The ones written as files appear in the Case bucket under `review-notices/`, one file each, for triage staff and reviewers to read. Not every Safety Notice becomes a file, though the Safety Cases API lists them all.

The fix is to alert on each new file under both prefixes, so that the team can respond promptly:

```
review-cases/
review-notices/
```

Those are the Amazon S3 paths.